A developer runs a recipe-planning app whose members log in with their Claude accounts. A support email arrives: "I stopped using your app. How do I cut it off from my Claude account myself?" The developer has been looking up each such person by hand in the Claude Console.

Sign in with Claude, a beta service on Claude Platform, lets users do this on their own. The lasting link between an app and a user's Claude account is called a sign-in connection, and either side can end it. The support reply can be three steps:

1. Go to claude.ai and open **Settings > Account**.
2. Find **External apps you signed in to with Claude**.
3. Unlink the recipe app there.

The reply should mention that an unlink can't be undone. Linking again requires signing in and approving offline access, the permission that lets the app keep its access, which creates a new connection.